Someone maintaining prompts for both Claude Sonnet 5 and Claude Opus 4.8 will meet nearly the same agenda twice. Tool use triggering, literal instruction following, design and frontend defaults, response length, and the calibration of effort and thinking depth appear for each model. For Sonnet 5 they are framed against Claude Sonnet 4.6. The Opus model adds a sixth subject, subagent control, in Anthropic's guide "Prompting Claude Opus 4.8."